Scanning Claude Platform's release notes, the developer of a support-ticket triage tool spots a setting that looks as if it could speed up her Claude API calls. She is tempted to switch it on that afternoon.

A new find is treated like any known latency lever. She first reads its own page, then classifies it by what it changes. Request and display settings, such as caching and streaming, aim to shorten the wait or its visible part without changing what the model can do. Loop and output changes alter what the model sees or writes. Tradeoffs, such as effort or model choice, exchange dollars, capability or answers for seconds.

When nothing else sets an order, the kinds are tested in that sequence. No kind skips the eval, the test set that scores results, so she runs her triage eval on the new setting before shipping it.